**Why can't I find any Hardware Buddy option in Claude on my Mac? And is it an official feature?**

The Hardware Buddy BLE API, which lets the Claude desktop apps talk to maker devices over Bluetooth LE, is only available when the apps are in developer mode. Turn that on in Claude for macOS or Windows through **Help → Troubleshooting → Enable Developer Mode**. This adds a **Developer** menu, where **Open Hardware Buddy…** opens the pairing window. On your second question, the answer is no: REFERENCE.md in anthropics/claude-desktop-buddy says the API is intended for makers and developers and "isn't an officially supported product feature."